The `skills` array of an agent in Claude Managed Agents (beta), spelled `Skills` in the C# and Go SDKs, attaches skills when the agent is created. Skills are reusable, filesystem-based resources of domain expertise. This array is one of two delivery routes; the other loads skills from a GitHub repository mounted on the session. Amazon Bedrock differs: agents there get skills from folders, without the Skills API or a GitHub repository.